The Anthropic Ruby SDK, distributed as the `anthropic` gem, supports the Claude API. It includes a tool runner, which is in beta and is reached through the beta namespace of the client as `client.beta.messages.tool_runner()`. One Anthropic offering is missing from the language so far: the Agent SDK is not yet available for Ruby.

```bash
gem install anthropic
```